**Q:** Chicken-and-egg problem: my KMS key policy allows only named workspaces, and the new workspace doesn't exist yet, so I have no ID to add. Which comes first?

**A:** The workspace comes first, without the key. On Claude Platform on AWS, a workspace gets its compartment ID and its ARN at creation, so those values don't exist earlier. To reuse an existing customer-managed encryption key (CMEK) whose policy lists workspaces, follow this order:

1. Create the new workspace with no key.
2. Edit the key policy, adding the workspace to each list it has.
3. Attach the key to the workspace last.

You can copy the **Compartment ID** under **Encryption key** on the Claude Console's Data retention page. Attaching can't be undone.